**`resources/directory/read` in the MCP Skills extension**

`resources/directory/read` is an optional method of the Model Context Protocol (MCP) Skills extension that lists a directory's direct children. It returns a `resources` array of items with `uri`, `name`, and `mimeType`. Clients MUST NOT call it unless the server declares `directoryRead: true`.

```json
{
  "jsonrpc": "2.0",
  "id": 4,
  "method": "resources/directory/read",
  "params": {
    "uri": "skill://code-review/references"
  }
}
```

The example uses protocol revision `2026-07-28` or later; the required `_meta` request metadata is omitted for brevity and MUST be included in every request.